Someone on a team building a plain-English-to-SQL assistant wrote the eval logger to copy the model name out of the app's settings file. It seemed harmless, since the name was right there. The team now plans to try several Claude models across tuning rounds and compare what each costs.

Claude Platform's hill-climbing workflow (`/claude-api hillclimb`), a loop of changing an app and rerunning a fixed eval, requires a different origin for that value. The `model` field on each `results.jsonl` row comes from the API response, never from configuration:

```json
{"prompt_id": "case_17", "rep": 0, "model": "claude-opus-5-6",
 "usage": {"input_tokens": 1200, "output_tokens": 480}}
```

Cost is the reason. `cost_usd` is derived from each row's `model` and `usage`, so the recorded name decides which rates apply. Taking it from the response means a model swap can't carry a stale rate into the cost figures.